**Q: Grouped by inference region and got a null row next to `global` and `us`. What is it, and can I pull out just those rows?**

A null there means the region is not set for that usage. On the Claude API's beta endpoint `GET /v1/organizations/analytics/usage`, the `inference_geo` dimension reports the inference region as `global` or `us`, and grouped rows can be null where no region is set.

Those same rows are what the filter `inference_geos[]=not_available` matches:

```
GET /v1/organizations/analytics/usage?starting_at=2026-03-01T00:00:00Z&group_by[]=inference_geo&inference_geos[]=not_available
```

The filter value is `not_available`, but the response field reads null. Without `inference_geo` in `group_by[]`, the field is null on every row, so null carries this meaning only on grouped reports.